**Local schema validation takes the place of transformation in Java**

Local schema validation is how the Claude Java SDK responds to unsupported constraints in a structured outputs schema: it rejects them. Most other Claude SDK helpers transform the schema, removing constraints such as `minimum` or `maxLength` and recording them in field descriptions. The Java SDK has no such transformation, so an unsupported constraint isn't rewritten on the developer's behalf. The validation is called local because the SDK runs it without sending a request.